**Check the agent's narration after changing the model ID**

A clean error log doesn't prove that a migration to Claude Opus 5.6 kept an agent interface intact. Compare what users read between tool calls before and after. On Claude Sonnet 5, Claude Opus 5, or Claude Opus 4.8, 4.7, 4.6, 4.5 or 4.1, every bit of that narration came through the Messages API as `text` blocks. The longer passages can disappear silently on Claude Opus 5.6, because they're now placed in a block type whose content is empty unless you request summaries: the `thinking` block.